**Q: My system prompt text is byte-for-byte identical, yet enabling citations on a Claude request caused a cache miss on it. Bug?**

A: That's expected. Turning citations on or off modifies the system prompt, even though your own text is unchanged, so Claude prompt caching invalidates the system cache and the messages cache that follows it. Cached tool definitions stay valid.

Two other switches have the same result. Enabling or disabling web search also modifies the system prompt. Moving between `speed: "fast"` and standard speed likewise invalidates the system and messages caches and leaves the tools cache alone. To keep hitting the cached system prompt, hold all three settings steady across requests that share it.